**Q: Self-hosted Claude Managed Agents: can a scheduled agent run work on a repo or an uploaded file? Is setup different from hosted?**

Setup follows the hosted service. Point your client at your own server first, and then create the scheduled deployment (the object that runs an agent at set times) as you would on hosted Claude Managed Agents.

What the self-hosted server accepts is limited, though. For a scheduled deployment, the initial events can only be user messages, and the resources can only be memory stores. So the answer to your first question is no: a scheduled deployment on a self-hosted server can't use a repository or an uploaded file. Design the recurring job around user messages and memory stores.